# Code review: a Claude Code settings change for the stable channel

**Proposed `~/.claude/settings.json`,** for a native installation running Claude Code 2.1.323:

```json
{
  "autoUpdatesChannel": "stable"
}
```

**Author's description:** "Moves me to stable and keeps my version. I plan to give teammates the same file so nobody can run old builds."

**Comment 1: the version isn't kept.** The key is right, and it is the same choice as `/config` → **Auto-update channel**. On its own, though, stable can take a native installation down to an older release. Run `claude --version`, copy the number at the start of the output into `minimumVersion`, and set both keys in one edit:

```json
{
  "autoUpdatesChannel": "stable",
  "minimumVersion": "2.1.323"
}
```

Background auto-updates and `claude update` then refuse anything below 2.1.323, and the installation holds there until stable serves a newer version.

**Comment 2: sharing the file doesn't enforce the minimum.** For an organization-wide minimum that user and project settings can't override, the `minimumVersion` key belongs in managed settings, which an organization enforces for its users.

**Comment 3: the pin doesn't stop old builds from running.** `minimumVersion` limits what updates install and has no say over startup. If the requirement is that Claude Code refuses to start outside a version range, an administrator also needs to set `requiredMinimumVersion` and `requiredMaximumVersion` in managed settings.

**Verdict:** add `minimumVersion` for this machine, and take the team-wide requirement to whoever maintains managed settings.